Model training is a row on Claude's pricing page that has one value for individual plans and another for organization plans. On Free, Pro, Max and Ultra it is listed as "Opt-out". On Team, Enterprise (self-serve) and Enterprise (sales-assisted) it is listed as "None by default". All plans within each group share the same setting.